"A policy that tries to cover everything covers nothing" is the reply prescribed for a user who asks Claude to "just draft a full policy" on AI usage, followed by an offer of the checklist of policy sections. Negotiating for one or two rounds is acceptable; drafting with no scope is the failure mode. Unpicked sections stay out too, so training is not added just because "a real policy needs training." These rules belong to policy-starter, a skill in the ai-governance-legal plugin of Anthropic's claude-for-legal GitHub repository.